**Building a spreadsheet for our Claude API latency search. Which headers, and which values for the status dropdown?**

For a measured latency search, meaning many changes to a Claude API workload weighed on an eval, the options table uses five columns:

```
Option | What it moves | Status | Result: seconds, quality, cost | Note
```

Each row is one lever (a candidate change) that was looked at. Limit the Status dropdown to four values:

- kept
- dropped
- can't tell
- not tried

A "not tried" row also needs its reason. Result holds the ratio to the same pass's baseline with its interval, then quality and cost per task. Note says which route measured the lever and what a trade gives up.